**Worked example: adding Claude Code to two dev containers**

A developer maintains two projects, each with a `devcontainer.json`, and wants the Claude Code CLI in both. The tool for this is the `claude-code` Dev Container Feature published from Anthropic's repository anthropics/devcontainer-features. The feature depends on Node.js and npm, so the two projects end up with different `features` blocks.

*Project one* uses a base image with no Node.js in it. The developer follows the configuration that the feature's README recommends for most setups and lists the Node.js feature next to the Claude Code feature:

```json
"features": {
    "ghcr.io/devcontainers/features/node:1": {},
    "ghcr.io/anthropics/devcontainer-features/claude-code:1": {}
}
```

*Project two* runs in a container where nvm is pre-installed and Node.js is already present. The Node.js feature is unnecessary here, so one entry is enough:

```json
"features": {
    "ghcr.io/anthropics/devcontainer-features/claude-code:1": {}
}
```

In this second container the Claude Code feature relies on the existing Node.js installation. The same single entry would serve if the project were based on a Node.js image instead of nvm, since any container that already has Node.js can use the Claude Code feature directly.

The developer works in VS Code, and the feature accounts for that editor: its one listed customization is the VS Code extension `anthropic.claude-code`. Both projects reference the same feature, so that customization is part of what each of them adds.